Mei, a research lab administrator, follows a plugin's settings to find where a new connector should go. The path leads only to packaged server files, and she sees no config file there to extend.

The cowork-plugin-customizer skill, part of the cowork-plugin-management plugin in Anthropic's anthropics/knowledge-work-plugins repository, covers this case. Normally the `mcpServers` field in `plugin.json` points to the MCP config file to edit. If that field points only to `.mcpb` files, which are bundled servers, the skill says to create a new `.mcp.json` at the plugin root and put the MCP configuration there.

Mei's new file can follow the skill's wrapped example:

```json
{
  "mcpServers": {
    "github": {
      "type": "http",
      "url": "https://api.githubcopilot.com/mcp/"
    }
  }
}
```